**`error_code` on a `plugin_errors` entry**

`error_code` is the stable identifier on each `plugin_errors` entry, and on each warning, in a marketplace validation report from the Claude Enterprise Plugins API. Its counterpart, `manifest_error_code`, is set when nothing could be validated. An entry holds just one `error_code`. If the plugin has several problems, that code belongs to the first, while `error` joins all of their messages.

```json
{
  "name": "deploy-helper",
  "error": "The plugin has a top-level bin/ directory.",
  "error_code": "marketplace_sync_bin_directory_not_allowed"
}
```